# Worked example: stopping one workspace's spans on Google Cloud (Anthropic managed)

An administrator reaches Claude through Google Cloud (Anthropic managed). The organization has a telemetry destination with an `include` workspace list, and one of the listed workspaces should no longer send spans there. The operation for this is Remove a Telemetry Destination Workspace, a beta endpoint of the Claude API that deletes one entry from a destination's workspace list.

The administrator first confirms the kind of list. Under `include`, removal stops the workspace's spans from going to the destination, which is the intended outcome. Under `exclude`, the same call would have started them.

Next comes the URL. The operation's path is `/v1/organizations/telemetry_destinations/{destination_id}/workspaces/{workspace_id}`, called with DELETE. On Google Cloud this path follows a prefix that names the project, the `global` location and `claudeOrganization/invoke`. The bearer token comes from `gcloud auth application-default print-access-token`.

```bash
curl https://claude.googleapis.com/v1/projects/$ANTHROPIC_GOOGLE_CLOUD_PROJECT/locations/global/claudeOrganization/invoke/v1/organizations/telemetry_destinations/$DESTINATION_ID/workspaces/$WORKSPACE_ID \
    -X DELETE \
    -H 'anthropic-version: 2026-10-21' \
    -H "Authorization: Bearer $(gcloud auth application-default print-access-token)"
```

Here `$ANTHROPIC_GOOGLE_CLOUD_PROJECT` holds the project, `$DESTINATION_ID` holds the `tdst_...` ID and `$WORKSPACE_ID` holds the `wrkspc_...` ID.

The call returns 200 with `type` set to `telemetry_destination_workspace_deleted`. The workspace is now off the `include` list, and its spans stop going to that destination. To remove a second workspace, the administrator sends another request with a different `$WORKSPACE_ID`, since each call removes one workspace.